Allowed users and the verified-domain restriction do not need to be re-entered when an organization goes from the earlier Claude in Slack to Claude Tag, because both settings are kept. The Slack app needs attention in one case only: the old install is missing a permission that Claude uses now. A Slack admin then follows an install link and approves the consent screen, installing over the current app. That link arrives at pairing time in the reply to `@Claude connect`.